A travel agency's assistant used to read tour brochures from web links without trouble. One morning every such request to the Claude API fails with `organization_media_urls_disabled`, although nobody touched the code.

That error code means an organization admin has turned off PDFs by URL in the Claude Console. With that setting in place, any request referencing a PDF by URL fails. The developer can send the brochure as base64 data, or upload it to the Files API and reference its `file_id`. In Python, the base64 route encodes the file and swaps the `source` of the `document` block:

```python
import base64

with open("document.pdf", "rb") as f:
    pdf_data = base64.standard_b64encode(f.read()).decode("utf-8")

document_block = {
    "type": "document",
    "source": {
        "type": "base64",
        "media_type": "application/pdf",
        "data": pdf_data,
    },
}
```

The block then goes in the user message's `content` list, ahead of the question.